The save step on the Claude Console's Data retention page does more than enable Enterprise Frontier Safeguards (EFS, beta) for a Claude Platform on AWS workspace. It also turns Anthropic Human Review off, and with EFS that review is always off. After the change takes effect, the small, specialized team at Anthropic stops reviewing the workspace's new prompts and responses. Your own team then has the job of reviewing Safety Cases.